**Is there an error code I can catch that tells me a browser tool call isn't under HIPAA readiness?**

Don't build on that idea, because the request isn't rejected. Claude's browser use tool is not covered under HIPAA readiness, yet requests that include it are not blocked. A Messages API call whose `tools` array holds this entry can succeed even though the HIPAA coverage is missing:

```json
{"type": "browser_toolset_20260801"}
```

A successful response is no evidence of coverage, and a failed request is not the signal that will warn you about the gap. The status is the same either way: the browser use tool is not eligible for HIPAA. Its zero data retention status is separate: eligible, with restrictions for Covered Models.